Permission requests that a Claude Code process has issued but not yet resolved are reported when an `initialize` request succeeds. Each one appears as a whole message of the form `{ type: "control_request", request_id, request }`, matching what a running session streams when it asks for permission. Searching the TypeScript Agent SDK's `SDKControlInitializeResponse` type for them finds nothing, because the list belongs to the control-response wrapper around that payload. Guaranteed to be present from Claude Code v2.1.268, the array is called `pending_permission_requests`.